**Can an MCP server trust `requestState` when it comes back?**

*My server created the value, so it's safe to decode and use, right?*

No. In SEP-2322, the Model Context Protocol's Multi Round-Trip Requests proposal (created 2026-02-03), `requestState` is state that passes through the client and is sent back to the server. A malicious or compromised client could try to modify it along the way. The proposal names three risks: altered server behavior, bypassed authorization checks, and corrupted server logic. To mitigate them, servers are required to validate `requestState`. SEP-2322 has Final status and is kept as a historical record of the accepted design, so refer to the current MCP specification for the authoritative requirements.